**Telling the auto mode classifier about a tool result**

In Claude Code's auto mode, a classifier reviews actions, and a hook can give it a fact about a finished tool call, such as where a query's output came from. From v2.1.236 on, a `PostToolUse` hook does so by returning `classifierContext`:

```json
{"hookSpecificOutput": {"hookEventName": "PostToolUse", "classifierContext": "This query ran against the staging database, not production."}}
```

The note goes to the classifier for its review of later actions, not to Claude. Untrusted tool output and third-party text must stay out, because the classifier attributes the note to the hosting application. The field suits one short statement about that call and shouldn't carry unrelated messages or an event stream.